The Spark plugin, listed in the Claude marketplace, lets Claude post team chat comments on shared email threads. Its listing calls this feature "Collaborate in context." The comments are attached to threads that are shared, which places the team discussion on the conversation it concerns. Spark as a whole connects Claude to a user's email, calendars, meetings and contacts.